**Q: Where in the `mcp_servers` hash do I put my token? I'm defining a Managed Agent in Ruby and expected an auth field next to the URL.**

The token does not go there. In Managed Agents, the agent only declares the MCP server, for example `{type: "url", name: "github", url: "https://api.githubcopilot.com/mcp/"}`. Authentication is kept in a vault, an object that stores credentials for MCP server URLs, and the session attaches that vault:

```ruby
session = client.beta.sessions.create(
  agent: {type: "agent", id: agent.id, version: agent.version},
  environment_id: environment.id,
  async_tools: {type: "enabled"},
  vault_ids: [vault.id]
)
```

Create the vault beforehand with `client.beta.vaults.create` and add the credential with `client.beta.vaults.credentials.create`. Because `vault_ids` is an array, a session can attach one vault or several. This example names the agent with the typed hash form, which includes its version.